**Q: The "Verified" label on Anry means Anthropic confirmed who the developer is, right?**

Yes. In the Claude marketplace, the Anry plugin shows "Verified" as its developer tier, and the marketplace explains that Verified plugins come from developers whose identity Anthropic has verified. For Anry, the developer is Flowganise Pty Ltd, the company named as the plugin's maker. The explanation attached to the label concerns the identity of the developer behind the plugin. Anry itself is the plugin that connects Claude to a user's website and ads so that Claude can say where customers are being lost, what each leak costs and what to change.